Every session worker at Oleg's manufacturing firm dies about a minute after launch, and his launch script then fires again for the same session. He wants evidence before changing anything.

Oleg operates on-demand runners in a Claude Code self-hosted environment, a public beta on Team and Enterprise plans, where the orchestrator runs a `spawn-runner` hook to start the runners that execute sessions. The thing to check is whether the hook waits for the runner. Sixty seconds is the default `--hook-timeout`; with a custom value, runners stop that long after the hook starts. To confirm that the timeout is the cause, he looks in the orchestrator's log for this text on every spawn request:

```
timed out after 60000ms, sending SIGTERM to process tree
```

The `60000` is his `--hook-timeout` in milliseconds. The fix is a hook that submits the runner to his platform and exits 0.